To be safe, a Python developer at a stargazing-tour operator wrote a helper that builds authentication, version, and beta headers by hand for each call that manages the company's Amazon S3 bucket for Claude's safety data. Most of that helper can go.

In Enterprise Frontier Safeguards (beta), an External Storage is Anthropic's record of your customer-owned bucket. On External Storage requests, the Anthropic Python SDK sends three things without help: the credential, the `anthropic-version` header, and `anthropic-beta: efs-2026-10-01`. The `ant` CLI and other SDKs such as TypeScript and C# do the same. The developer sets `ANTHROPIC_AUTH_TOKEN` to an `org:admin` access token and unsets `ANTHROPIC_API_KEY`.

One piece must stay. Workspace requests that set `inference_data_privacy`, such as attach and detach, get no automatic beta header, so `efs-2026-10-01` has to be passed to the SDK there, or with `--beta` in the CLI.